Lucía maintains the app for a gym franchise and has to let members message the front desk. She has the individual calls scattered in her notes but is unsure which one goes first and where signing in belongs.

The chat pattern in the Android Contact Center examples of the partner-built Zoom plugin (anthropics/knowledge-work-plugins) shows five steps in a fixed order. It gets the service, initializes it, attaches a `ZoomCCChatListener` (the object that receives chat events), logs in, and finally fetches the UI:

```kotlin
val service = ZoomCCInterface.getZoomCCChatService()
service.init(
    ZoomCCItem(
        entryId = chatEntryId,
        sdkType = ZoomCCIInterfaceType.CHAT,
        serverType = CCServerType.CCServerWWW
    )
)
service.addListener(object : ZoomCCChatListener {
    override fun unreadMsgCountChanged(count: Int) {}
    override fun onClientEvent(event: ClientEvent) {}
    override fun onEngagementEnd(engagementId: String) {}
    override fun onEngagementStart(engagementId: String) {}
    override fun onLoginStatus(status: IMStatus?) {}
    override fun onError(error: Int, detail: Long, description: String) {}
})
service.login()
service.fetchUI()
```

Signing in with `login()` therefore comes after the listener is added and before `fetchUI()`.